Every night, a school district's agent opens a desktop timetable program and clicks through menus to export rosters. It ran on Claude Opus 4.8. The morning after the model swap, the log holds a 400 error that begins:

```text
'claude-opus-5-6' does not support tool types:
```

The capability involved is computer use, which lets Claude operate a computer's interface through a tool. Claude Opus 5.6 supports it through the `computer_toolset_20260801` toolset. Any earlier version is refused with a 400 error, including `computer_20251124` and `computer_20250124`. The wording above is what the Claude API returns, and the message goes on to name the type that was rejected, which shows exactly which declaration to replace.

The developer declares `computer_toolset_20260801`, removes the earlier version's beta header, and updates the agent loop for the toolset, since Claude Opus 5.6 can send several actions in one turn.